The agent helper is the signed binary that Claude Desktop on third-party (3P) launches to run chats, tasks, and Code sessions. On macOS it is at this path:

```
~/Library/Application Support/Claude-3p/claude-code/<version>/<build-id>/claude.app/Contents/MacOS/claude
```

The `<build-id>` part is a 12-character folder name that differs from build to build. A standard (non-3P) install of Claude Desktop uses `~/Library/Application Support/Claude/` instead, followed by the same subpath.